**On a Compliance API 429, should I sleep until the reset timestamp or follow `retry-after`? And what if our proxy drops the header?**

Follow `retry-after`. It holds the number of seconds to wait, and it might run slightly past `anthropic-ratelimit-requests-reset` because a small safety margin can be added. In this response the reset is 23 seconds away, yet the correct wait is 25:

```http
HTTP/1.1 429 Too Many Requests
date: Tue, 21 Apr 2026 14:38:02 GMT
retry-after: 25
anthropic-ratelimit-requests-reset: 2026-04-21T14:38:25Z
```

When an intermediary such as your proxy strips `retry-after`, use exponential backoff: wait 1 second first, double the delay each time, and cap it at 60 seconds.